**`HTTPS_PROXY` and other fixes for failed Claude Code update downloads**

`HTTPS_PROXY` is the variable to set before running the Claude Code installer or `claude update` when your network requires a proxy. It's one of three steps for a download that dropped or timed out. The first is to run `claude update` again. If a corporate proxy keeps closing the transfer, ask your network team to allow the full download from `downloads.claude.ai`.